Regarding HIPAA, fine-grained tool streaming is listed as Eligible, meaning that it is eligible for HIPAA readiness on Claude Platform. The feature belongs to the Messages API and delivers a tool's input while Claude is generating it, with no buffering or JSON validation on the server. Its HIPAA status has no qualifier attached. This differs from its zero data retention status, which is also Eligible but notes that restrictions apply to Covered Models.